`@server.on_subscribe` and `@server.on_unsubscribe` are the subscription lifecycle hooks in the example Python server SDK of SEP-3415 (MCP Events Extension, non-normative guidance, created 2026-10-05). The first sets up an upstream listener for a subscription's arguments, and the second tears it down. The SDK calls them in all delivery modes, so the logic is written once.

```python
@server.on_subscribe("slack.message")
async def on_subscribe(context, arguments, subscription_id):
    await slack.join_channel(arguments["channel"])

@server.on_unsubscribe("slack.message")
async def on_unsubscribe(context, arguments, subscription_id):
    await slack.leave_channel(arguments["channel"])
```